**Q: Does Anthropic ever document an entire Claude generation in one go, or is it always model by model?**

It has done so three times. These documents are titled with a generation number and cover that generation's models rather than individually named ones:

- Claude 4 System Card, for the Claude 4 models: https://www.anthropic.com/claude-4-system-card
- Claude 3 Model Card, for the Claude 3 models: https://www.anthropic.com/claude-3-model-card
- Claude 2 Model Card, for the Claude 2 models: https://www.anthropic.com/claude-2-model-card

Note the wording, since it shows up in the URLs too: Claude 4 has a "system card", while Claude 3 and Claude 2 have a "model card". The other cards on the Claude Platform "Model cards" page name either one model, such as Claude Opus 4.1, or a pair.